**My last progress update vanished after I aborted the call**

*Async tools on the Claude Messages API. I swapped a progress result for a `failed` one, and the partial test output was gone. Should I have appended instead?*

Replacing was right, provided that no response from Claude follows the call's last result in `messages`. In that case, the `failed` result takes the last result's place and isn't added as a second one.

What went wrong is the copy step. A progress update is a late result with `status: "running"` that carries new output. When you replace one, move its output into the `failed` result's `content`, after the job ID and before the closing text. Otherwise it's lost. If a response from Claude does follow the last result, add the `failed` result normally.